Twenty-two percent is the default effective rate Claude uses for a rough estimate of federal income tax for most small-business owners. One rate is applied across the estimate, and the default holds only until the user provides more information. Because 22% is an assumption, it has to be called out explicitly. The instruction is part of the 2025 tax-year calculation assumptions in the tax-season-organizer skill of Anthropic's Small Business plugin.